Researchers at a seed-breeding lab need to read and edit field-trial notes from Claude Enterprise, and they don't want to sign in over and over. Their MCP server is reached through an MCP tunnel, and the lab's developer is deciding what permissions Claude should ask for.

That choice goes in **Requested scopes**, a field of **Tunnel OAuth configuration** (the connector setting that stores the OAuth values). It lists the scopes that Claude requests at sign-in, with spaces between them:

```
openid docs:read docs:write offline_access
```

The last entry addresses the researchers' concern. If the authorization server's metadata lists `offline_access`, including it keeps members connected. With dynamic client registration, each scope in the field also has to be among those that Claude registers for the client.